**From signing request to a key the proxy can read**

The proxy of a manually installed MCP tunnel on Claude Platform (research preview) needs a 90-day certificate signed by your CA and a key it can open. Create the key and signing request:

```bash
openssl req -newkey rsa:2048 -nodes -keyout data/tls.key -out /tmp/server.csr -subj "/CN=${TUNNEL_DOMAIN}"
```

Sign the request, applying the extension file:

```bash
openssl x509 -req -in /tmp/server.csr -CA data/ca.crt -CAkey data/ca.key -CAcreateserial -out data/tls.crt -days 90 -extfile data/tls.ext
```

One obstacle remains. The container runs as non-root UID 65532 and reads through a bind mount, where a host-owned file stays closed to it unless world-readable. Fix that with `chmod 644 data/tls.key`.